**Q: I've always assumed that models with the same version number were trained up to the same date. So Opus 5, Sonnet 5 and Fable 5 all match, right?**

They don't. A shared version number doesn't guarantee a shared knowledge cutoff, the date where a model's training data ends. Claude Opus 5 was trained on data up until May 2026, whereas Claude Sonnet 5 and Claude Fable 5 were trained on data up until January 2026, four months earlier. An event from March 2026 thus falls before Claude Opus 5's cutoff but after the cutoff for Sonnet 5 and Fable 5, which may not be aware of it. Look up the cutoff by the full model name.